`BetaMessageBatchIndividualResponse` is the return type given for the Claude API's Retrieve Message Batch results endpoint (`GET /v1/messages/batches/{message_batch_id}/results`). Although it is listed as the return type, it does not represent the response as a whole. It describes a single line in the `.jsonl` file that the endpoint streams. Each of those lines is a JSON object containing the result of one request in the Message Batch.